Kofi, an account executive, needs to tell a customer whether a contract change went through, but Ines, who was handling it, is on leave until next week. He doesn't know who picked it up.

Ines runs her work from her own Slack channel with Claude Tag (Claude in Slack), and she pinned a handoff message there before leaving. Kofi can go to that channel, tag `@Claude`, and ask where the contract change stands or who owns it now. Claude answers from three places: the pinned handoff message, the channel's history, and channel memory, which is what Claude has learned in that channel and carries into later threads. The question has to be asked in Ines's channel, since that is where she told Claude to answer from her handoff.